**Which companies can a workshop agent look up?**

Ironvane Freight Systems, Tinplate Merchant Systems and Bucklefern Commerce Holdings are the fictional companies available in the guided demo of anthropics/agent-sdk-workshop, a Python workshop on the Claude Agent SDK. For a breakout, check `data/*.json` to see what it contains. Real companies are absent, which explains results like "No customer data available" and "No news found for 'Apple'". The agent usually recovers, since the error text names the known entries. The limit exists because the workshop relies on mock tools.